`EffortLevel` is the Python Agent SDK type that guides how deeply Claude thinks. It is a `Literal` with five values:

```python
EffortLevel = Literal[
    "low",  # Minimal thinking, fastest responses
    "medium",  # Moderate thinking
    "high",  # Deep reasoning
    "xhigh",  # Extended reasoning; falls back to "high" on models that don't support it
    "max",  # Maximum effort
]
```

One value depends on the model in use. `"xhigh"` requests extended reasoning, and on a model that doesn't support it, the level falls back to `"high"`. The scale runs from `"low"`, which gives the fastest responses, up to `"max"`.